**My skill is over the limit. Is it forbidden?**

*I publish an Agent Skill over MCP with about 600 template files. I heard hosts have to reject anything above 512. True?*

Not quite. Under SEP-2640, the MCP Skills Extension proposal (created 2026-04-23, status Final), hosts MUST support skills up to and including 512 resources and 16 MiB in total file size, and they MAY support larger ones. A host could therefore accept your skill, but none is obliged to. On your side, servers SHOULD NOT serve a skill that exceeds either limit, because such a skill is not guaranteed to be loadable by any conforming host. To get that guarantee back, bring the skill to 512 entries or fewer, counting `SKILL.md`, while staying within 16 MiB.